**Flashcards: fine print on Claude PDF support**

Two delivery methods recur on these cards. A base64 source puts the encoded PDF inside the request. A `file_id` source points to a PDF uploaded earlier through the Files API.

**Front:** On Microsoft Foundry, what does a `file_id` source require?
**Back:** It requires a Hosted on Anthropic deployment.

**Front:** Through which API, and for which models, does Microsoft Foundry list PDF support?
**Back:** It lists the Messages API, with all Claude models.

**Front:** Name the two platforms whose PDF listing combines "Messages API only" with "base64 only."
**Back:** They are Amazon Bedrock (bedrock-runtime) and Claude Models on Google Cloud (Google managed). Both cover all models.

**Front:** Does Claude Models on Google Cloud (Google managed) accept a `file_id` source for a PDF?
**Back:** It does not, because that platform is limited to base64 sources.

**Front:** Which PDFs are HIPAA eligible?
**Back:** Those sent inline through the Messages API are eligible.

**Front:** A PDF reaches Claude through the Files API. What is its HIPAA status?
**Back:** It is not HIPAA eligible.

**Front:** What is the zero data retention status of PDF support?
**Back:** It is eligible, and restrictions apply to Covered Models.

**Front:** Which endpoint is listed as applicable for PDF data handling eligibility?
**Back:** The listed endpoint is `/v1/messages`.